An accountant taking on a new client has to review the client's ledger categories, fix a few, add some, and possibly set up many at once. He wants to see whether Claude, through an accounting plugin, has tools for that kind of setup work.

The Jaz Accounting plugin in the Claude marketplace lists these account tools:

```
list_accounts
search_accounts
create_account
update_account
bulk_upsert_chart_of_accounts
```

Going by their names, the first two list and search accounts, the next two create and update one, and `bulk_upsert_chart_of_accounts` works on the chart of accounts, the full set of ledger accounts, in bulk. Next to these, the listing shows two more general tools, `get_organization` and `get_my_context`.